Because a gate patch is new code that can introduce bugs, it must be adversarially reviewed and kept small: either a direct fix to the ordering (checking enablement before parsing) or the smallest always-on mechanism native to the platform, never a custom framework. Alongside the gates comes regression.patch, a suite spanning all basic default functionality, with instructions for running it. Claude runs nothing, so all gates are reported as unverified. The "Done when" checklist of Default Attack Surface Reduction, in the attack-surface-analysis skill of Anthropic's Claude Security plugin, requires each of these.